**Glossary for the cost-plausibility screen in a Claude cost search**

The terms below belong to eval-driven searches that reduce the cost of a Claude app by walking a grid of model tier × effort.

**Low cell.** A tier run at low effort, which is the cheapest cell in that tier's row.

**Billing texture.** The token profile that a workload is billed for at a given effort.

**Cost-plausibility screen.** The test that decides which tiers belong in the grid. For each candidate tier it projects the low cell at matched effort, multiplying the tier's token prices by a low-effort texture. The round-0 diagnostic, the measurement step that precedes grid spending, has already obtained that texture on the old model. When only the baseline's own-effort texture is available, it is discounted by the measured round-0 effort ratio before the bar is applied.

**Above-grid extension.** The place for a tier that the screen removes. Removal needs two findings together. First, no projection within the documented error band puts the tier's low cell under the medium cell of the next tier down. Second, no measured or reported token-economy evidence suggests that the tier closes the gap in this workload's regime.

**Token economy.** The tendency of smarter tiers to use fewer tokens per task. Its size varies with the regime and with the pair of models compared. The economies measured so far are single-draw readings, which support a direction and not a magnitude.

**One-sided design.** The rule that a doubtful tier stays in the grid. Wrongly including a tier costs little, since the entry probe is that tier's cheapest cell and a fail prunes a whole column. Wrongly excluding one goes unnoticed, and the on-fail extension trigger (the walk's single upward move) is the only thing able to catch it.